# Worked Example: Rewriting a Get Skill Call from AWS for Microsoft Foundry

A developer has a working request to Get Skill, the beta Claude API endpoint `GET /v1/skills/{skill_id}`, written for Claude Platform on AWS. They want the same kind of lookup written for Microsoft Foundry.

**Starting point.** The AWS request uses SigV4 request signing, an access key pair, a session token and a workspace ID header:

```bash
curl https://aws-external-anthropic.$AWS_REGION.api.aws/v1/skills/$SKILL_ID \
    -H 'anthropic-version: 2026-10-21' \
    --aws-sigv4 "aws:amz:$AWS_REGION:aws-external-anthropic" \
    --user "$AWS_ACCESS_KEY_ID:$AWS_SECRET_ACCESS_KEY" \
    -H "x-amz-security-token: $AWS_SESSION_TOKEN" \
    -H "anthropic-workspace-id: $ANTHROPIC_AWS_WORKSPACE_ID"
```

**Change 1: the URL.** The regional host `aws-external-anthropic.$AWS_REGION.api.aws` is replaced by the Foundry resource's host, `$ANTHROPIC_FOUNDRY_RESOURCE.services.ai.azure.com`. Foundry also adds an `/anthropic` segment before `/v1/skills/`.

**Change 2: the credentials.** The `--aws-sigv4` option, the `--user` option and the `x-amz-security-token` header all go away. One `api-key` header takes their place.

**Change 3: the endpoint's own headers.** Get Skill lists three headers, all optional: `anthropic-version` is a string, `anthropic-beta` is an array of AnthropicBeta values, and `anthropic-workspace-id` is a string. The AWS example sends the version and the workspace ID. The Foundry example sends only the version, and neither example sends `anthropic-beta`.

**Result.**

```bash
curl https://$ANTHROPIC_FOUNDRY_RESOURCE.services.ai.azure.com/anthropic/v1/skills/$SKILL_ID \
    -H 'anthropic-version: 2026-10-21' \
    -H "api-key: $ANTHROPIC_FOUNDRY_API_KEY"
```

Two parts stayed the same through the rewrite: the path ending `/v1/skills/$SKILL_ID` and the header `anthropic-version: 2026-10-21`. The Foundry command reads three variables, `ANTHROPIC_FOUNDRY_RESOURCE`, `ANTHROPIC_FOUNDRY_API_KEY` and `SKILL_ID`.